An analyst receives a prospect's brokerage statement and notices that one description field looks like a spreadsheet calculation. She wants to know what happens to that field when the statement becomes a table or a workbook. Claude for Financial Advisors, Anthropic's plugin for advisors, covers this in the rule written into its agents that content from third parties, such as prospect statements, client emails, CRM notes and testimonials, is untrusted. Under that rule, a value taken from such content gets two kinds of handling. When it goes into a table cell, it is escaped. When it goes through a spreadsheet conversion, it is stored as text and never as a formula. The odd field in her statement should therefore arrive as plain text.